`max_tokens` names two related things in the Claude Messages API: the limit you set on a request, and the `stop_reason` value returned when Claude reaches that limit. Seeing the value means the output is truncated. You can raise the limit or make another request to continue the answer. Requests that enable Resumable Messages (beta) follow that feature's own steps for this stop instead. In the Python SDK:

```python
client = anthropic.Anthropic()
response = client.messages.create(
    model="claude-opus-5-6",
    max_tokens=10,
    messages=[{"role": "user", "content": "Explain quantum physics"}],
)

if response.stop_reason == "max_tokens":
    print("Response was cut off at token limit")
```